**Keeping Inter, Roboto, Open Sans and Lato out of a design**

Inter, Roboto, Open Sans, Lato and default system fonts make up a "Never use" list that a developer can add to Claude's system prompt when generating frontends. The reasoning behind the list is that type signals quality instantly, and these fonts count as boring and generic. The list appears in the Claude Cookbook frontend aesthetics guide (October 21, 2025, demonstrated with `claude-sonnet-5-5`), inside the font-focused block known as the typography-only prompt.